By default, a worker can start a sandbox the moment a session is created on a self-hosted Claude Managed Agents server, before any tool call has asked for one. That behavior, named `immediate`, makes the first tool call wait least. A deployment where many sessions never need a sandbox can switch to `tool_call`, which holds off until a tool call needs the sandbox. Both are values of `scheduler.sandbox_claim` (`CMA_SCHEDULER__SANDBOX_CLAIM`).